The AI Integration guide, `examples/ai-integration.md`, belongs to the zoom-rtms skill, the Zoom plugin's reference for Zoom Realtime Media Streams (RTMS). The skill points to it for two use cases. For meeting transcripts, the guide covers Whisper, Deepgram and AssemblyAI. For recording meetings, the skill links to the guide's part on gap-filled recording (`examples/ai-integration.md#audio-recording`), alongside audio and video configuration in `references/media-types.md`.